`CHANGELOG.md` in the 0.13.0 archive of self-hosted Claude Managed Agents is required reading for an upgrade from any release earlier than 0.13.0. Follow it in addition to the other changes that apply to your release, including those for 0.14.0 or earlier and for 0.15.0 or earlier. The name of the archive that you installed from contains your release number.